A mobile developer wants to hand Claude Code a feature, go to a meeting, and come back to progress. Approving every step would stall the work, but switching off the checks on his own machine makes him uneasy.

Auto mode in Claude Code covers that middle ground. It sits between Manual mode, where he approves most edits and commands himself, and `bypassPermissions`, which skips most permission prompts and safety checks. In auto mode, Claude works without stopping for routine approvals, and a classifier model checks actions in a fixed order before they run.

Interactive terminal and VS Code sessions start in auto mode, and `Shift+Tab` cycles through the modes if he has left it. If he has turned on the sandbox with `/sandbox`, it still confines the shell commands it wraps. The classifier makes judgment calls and can be wrong, so his "never" rules belong in deny rules or hooks.